**How heavily did HumanLayer lean on Claude Code when it was looking for a new direction?**

Completely, by Dexter Horthy's account in Anthropic's November 2025 article on YC startups. While the HumanLayer team explored alternative product ideas and pivot angles, it built its experiments with Claude Code, starting immediately after Anthropic launched the tool. "We just wrote everything with Claude Code," Horthy said. He also singled out a later release: "When the Claude Agent SDK launched with Opus 4 and Sonnet 4, enabling headless agent execution, we knew this was going to be a big deal." Headless execution means running an agent without an interactive interface.